Two accountants at a retail chain could not get into Claude through Ping single sign-on, and their administrator had to decide whether to rework the company-wide configuration or look at those two people.

The number affected points to the answer. When most or all provisioned people share the same email format mismatch, the problem is systemic, and the fix belongs in the identity provider's SCIM attribute mapping. With only one or two affected, the cause is likely in those accounts. In PingOne, the administrator goes to Identities → Users → [User] and compares the Username and Email values. With PingFederate and LDAP, she checks the person's LDAP record and compares `mail`, `userPrincipalName`, `sAMAccountName` and any other attribute used in the adapter mapping. This applies to Claude Enterprise plans and Console organizations with SCIM provisioning.